**Several labeled choices: where the options live**

An IT administrator is extending his company's Model Context Protocol (MCP) server so that managers can request software for new hires. A manager may need several packages, each stored under a short ID with a readable name. He copied a pick-one field, changed its type to an array, and left the options where they were.

The schema he needs is `TitledMultiSelectEnumSchema`, the MCP elicitation schema (`elicitation/create`, version 2026-07-28) for choosing multiple values that have display titles. It uses `type: "array"` and a required `items` object whose `anyOf` array lists `{ const, title }` options. That differs from `TitledSingleSelectEnumSchema`, which keeps its options in a top-level `oneOf`.

```json
{
  "type": "array",
  "title": "Software",
  "items": {
    "anyOf": [
      { "const": "pkg-cad", "title": "CAD suite" },
      { "const": "pkg-stats", "title": "Statistics tool" }
    ]
  }
}
```

Optional properties are `title`, `description`, `minItems`, `maxItems` and `default`.